Back from a week away, a site reliability engineer starts his rotation on Monday morning. He has minutes, not an hour, to learn what is being watched and what comes next.

If his team runs Anthropic's On-Call Kit (anthropics/oncall-kit), the answer sits at the top of `lessons.md`, its incident log. A single line beginning with "Status:" is kept current there, and entries follow below it, newest first. The template calls this banner the resume point: any person or Claude session that picks up the file can read the first five lines and know where things stand. The template has Claude update the banner each time it appends an entry. Its sample banner text reads:

```
quiet week; watching the
runner-image pin from INC-example; next: promote #merge-queue (3
recurrences)
```